Six stages make up the hiring pipeline that Anthropic's HR plugin asks Claude to work with. The first is Sourced and the last is Accepted. Between those endpoints come Screen, Interview, Debrief and Offer, in that order, so the team's debrief falls after interviews and before an offer is extended. This sequence is defined in the `recruiting-pipeline` skill, part of the human-resources plugin in the anthropics/knowledge-work-plugins GitHub repository.